Motion Creative Analytics is a Claude marketplace plugin aimed at marketers. It connects Claude to a user's Meta ad data, and its listing states the intended benefit in one sentence: "Motion helps marketers make faster, data-driven decisions about what to create next." That statement is Motion's own claim about the plugin, and the decision it refers to is the choice of what to create next.